You edited the settings file, put `serve: false` under `risk_detection`, and risk detection is still on for your self-hosted Claude Managed Agents server. If the server runs on Docker Compose, open `.env`, because one line there overrides the file. Removing it and then following the Docker Compose restart step lets the file's setting take effect. Paused agents that should run again need resuming beforehand. The line to look for is `CMA_RISK_DETECTION__SERVE`.